While reviewing a pull request for a webinar page, a senior developer sees that her colleague wrote the meeting password field entirely in lowercase. She wants to confirm the exact field names before approving.

The `build-zoom-meeting-sdk-app` skill in the Zoom plugin in Anthropic's anthropics/knowledge-work-plugins repository shows them for the Zoom Meeting SDK's full-page Client View. `ZoomMtg.join()` takes `sdkKey`, `signature`, `meetingNumber`, `userName` and `passWord`, plus `success` and `error` callbacks. The skill flags two of these in comments: the signature is to be generated server-side, and the password field is camelCase with a capital W.

```javascript
ZoomMtg.join({
  sdkKey: 'YOUR_SDK_KEY',
  signature: 'YOUR_SIGNATURE',  // Generate server-side!
  meetingNumber: 'MEETING_NUMBER',
  userName: 'User Name',
  passWord: '',  // Note: camelCase with capital W
  success: function(res) { console.log('Joined'); },
  error: function(err) { console.error(err); }
});
```

Her review comment asks for `passWord`.